**Q: My code posts a user message to a session with the Anthropic Python SDK, and I want that call to sit under a span I named myself. Do I need to pass my span object into the SDK method?**

No span argument is needed. Make your OpenTelemetry span the current one and call the SDK within it. Get a tracer with `trace.get_tracer("my-service")`, open the span with `start_as_current_span`, and indent the call beneath it. This example uses the beta method `client.beta.sessions.events.send`, with `session` being an existing session:

```python
from opentelemetry import trace

tracer = trace.get_tracer("my-service")

with tracer.start_as_current_span("summarize_issues"):
    client.beta.sessions.events.send(
        session.id,
        events=[{"type": "user.message", "content": [{"type": "text", "text": "Summarize the open issues"}]}],
    )
```

The `summarize_issues` span then contains the SDK span, which contains the API span.